**We run Claude Platform on AWS in two Regions. I figured one Admin API call could put all our workspaces on a telemetry destination. Right?**

Not in one call. A telemetry destination is where the API sends OpenTelemetry spans, and on Claude Platform on AWS you manage destinations with requests signed with your AWS credentials and sent to a regional host:

`https://aws-external-anthropic.{region}.api.aws`

Each request can include only workspaces that belong to your AWS account in the Region the request goes to, so workspaces in the second Region can't appear in it.

Permissions come from your IAM policy. It determines who can manage destinations and also who can add a workspace to one or remove it. The Console on this platform has no Workspace Admin role.